**Where blocking on an unfinished task is tolerated in the C# SDK**

A synchronous `Stream` override and a synchronous `Dispose` override are the only places where the Anthropic SDK for C# lets code block on an unfinished task without an Important review finding. Anywhere else, a reviewer flags these forms when the task has not finished:

```csharp
.GetAwaiter().GetResult()
.Wait()
.Result
```

The instruction sits under "This repository's own rules" in the `REVIEW.md` file of anthropics/anthropic-sdk-csharp.